**What does the setup for deferred tools look like in Python?**

With the Claude API and Anthropic's Python SDK, it takes three pieces: the tool search tool's definition, a small set of tools that stay loaded, and `defer_loading` on everything else. This version comes from an insurance claims agent, where `tools_full` is the list of all your tool definitions:

```python
tool_search = {"type": "tool_search_tool_regex_20251119", "name": "tool_search_tool_regex"}
always_on = {"get_claim", "approve_claim", "deny_claim", "route_to_supervisor", "refer_to_siu"}

deferred_tools = [tool_search] + [
    ({**t, "defer_loading": True} if t["name"] not in always_on else t) for t in tools_full
]
```

Pass `tools=deferred_tools` to `client.messages.create`. The five always-on tools and the search tool render into the prefix unchanged, and Claude loads the remaining tools by name when it needs them.